The `zoom-video-sdk-unity` skill in the Zoom plugin for Claude opens with a numbered "Start Here" list that sets a reading order. It begins with `unity.md`, moves through concepts, an example and scenarios, then reference files, and ends with troubleshooting:

1. `unity.md`
2. `concepts/lifecycle-workflow.md`
3. `concepts/architecture.md`
4. `examples/session-join-pattern.md`
5. `scenarios/high-level-scenarios.md`
6. `references/unity-reference-map.md`
7. `references/environment-variables.md`
8. `references/versioning-and-compatibility.md`
9. `troubleshooting/common-issues.md`